**Reviewing tickets that Claude Tag files from a call**

Claude Tag files tickets from the action items it finds in a call transcript, and those items need a human check first. Before anyone starts work on a ticket, read the action items against the transcript. If an owner or a date is wrong, correct it in the thread under the transcript post, where Claude published its notes.